`thinking.budget_tokens` has one of two ceilings on the Claude API, and interleaving decides which one applies. The field sets the fixed budget for extended thinking, a deprecated setting for earlier Claude models.

- Interleaving not in effect: the budget must be below `max_tokens`.
- With the `interleaved-thinking-2025-05-14` beta, which enables thinking after tool results on certain models: the budget must be no larger than the model's context window size.

Going over either ceiling returns a 400 `invalid_request_error`. Claude Opus 4.6 ignores the beta.